"The Way of Code" is a project by music producer Rick Rubin. It paired 81 meditations with interactive artifacts, creations built with Claude, that anyone can reshape with Claude. Anthropic cited the project in its June 25, 2025 artifacts announcement and described it as exploring how conversation itself becomes a form of creative expression.